**Who closes the desktop after a computer toolset run?**

Your code does. In the Anthropic TypeScript SDK, you construct the desktop driver (your `BetaAbstractComputerToolset20260801` subclass, built with a backend and a `confirm` approval function), list it in `tools`, iterate over the messages, and call `desktop.close()` yourself afterward. The beta tool runner, `beta.messages.toolRunner()`, leaves the desktop open in every case.

```ts
import Anthropic from '@anthropic-ai/sdk';
import { MyDesktop, confirm } from './my-desktop';

const desktop = new MyDesktop(backend, { confirm });
try {
  const runner = new Anthropic().beta.messages.toolRunner({
    model: 'claude-sonnet-5-6',
    max_tokens: 1024,
    tools: [desktop],
    messages: [{ role: 'user', content: 'Open the calculator.' }],
  });
  for await (const message of runner) console.log(message);
} finally {
  await desktop.close(); // the runner never does this
}
```